**`session.thread_status_terminated` as the completion signal for a run thread**

`session.thread_status_terminated` on the primary thread's stream tells a client that a thread in a Claude Managed Agents (beta) workflow run is done. A workflow is a program that the primary thread's agent writes and the server runs. The event reports completion only: the result that the thread handed back to the workflow is not recorded in this event or in any other.